**Migration note: retiring a custom chunk protocol between a Node server and a Claude chat page**

Suppose a chat application calls the Claude Messages API on its server and passes replies to the browser in a format of its own, with a "begin" marker, text chunks, an "end" marker and a trailing token count. The Claude TypeScript SDK can relay a stream itself, which makes this format unnecessary.

**Markers.** A Claude stream already has boundaries. One `message_start` event with message metadata opens it, one `message_stop` event marks it complete, and `message_delta` reports `stop_reason` and usage.

**Server.** The encoder gives way to one return statement:

```typescript
const stream = client.messages.stream({
  model: "claude-opus-5-6",
  max_tokens: 64000,
  messages: [{ role: "user", content: "Suggest a name for a bakery" }],
});
return new Response(stream.toReadableStream());
```

**Browser.** The decoder is replaced by `MessageStream.fromReadableStream`, which rebuilds the stream from the response body and needs no API key:

```typescript
import { MessageStream } from "@anthropic-ai/sdk/lib/MessageStream";

const res = await fetch("/api/chat");
const stream = MessageStream.fromReadableStream(res.body!);
stream.on("text", (delta) => console.log(delta));
const message = await stream.finalMessage();
console.log(message.usage.output_tokens);
```

**Token count.** `finalMessage()` supplies the complete message even though the reply was streamed, and its `usage.output_tokens` field replaces the trailing count. The same call works on a `client.messages.stream({...})` stream after a `for await` loop.

**Behavior change to review.** The old format carried only text. `toReadableStream()` forwards every event, which includes thinking and tool calls, and the rebuilt browser stream receives all of them. An endpoint whose users should not see thinking or tool calls should send only the text instead of relaying the full stream.